# Destination and timing in Claude Code's OTLP export

OTLP is the protocol with which Claude Code delivers OpenTelemetry data to a collector. Each kind of data, such as metrics or logs, is called a signal. Two groups of environment variables decide where the signals go and how often Claude Code acts.

## Destination

One address and one protocol serve every signal. `OTEL_EXPORTER_OTLP_ENDPOINT` holds the collector's address, such as `http://localhost:4317`. `OTEL_EXPORTER_OTLP_PROTOCOL` holds one of `grpc`, `http/json` and `http/protobuf`. A signal departs from these general values when it has a variable of its own. Setting `OTEL_EXPORTER_OTLP_METRICS_ENDPOINT` to `http://localhost:4318/v1/metrics`, for instance, redirects metrics and leaves logs at the general address. `OTEL_EXPORTER_OTLP_METRICS_PROTOCOL`, `OTEL_EXPORTER_OTLP_LOGS_ENDPOINT` and `OTEL_EXPORTER_OTLP_LOGS_PROTOCOL` override in the same way. Terminal sessions that export to a collector set in the Enterprise Admin Console don't follow the endpoint and protocol variables.

## Timing

Three intervals are configurable, all in milliseconds.

| Variable | Controls | Default |
| - | - | - |
| `OTEL_METRIC_EXPORT_INTERVAL` | Metrics export | 60000 |
| `OTEL_LOGS_EXPORT_INTERVAL` | Logs export | 5000 |
| `CLAUDE_CODE_OTEL_HEADERS_HELPER_DEBOUNCE_MS` | Refresh of dynamic headers | 1740000 |

By default, then, logs go out every five seconds and metrics once a minute. The metrics variable is spelled with the singular `METRIC`, while the logs variable uses the plural `LOGS`. Shorter export intervals help during debugging and should be reset for production use.

The third interval doesn't govern export. It sets how often Claude Code refreshes dynamic headers, which is every 29 minutes unless changed. A value of `900000` makes the refresh happen every 15 minutes.